In the Claude app for iOS and Android, the text input field shows a microphone icon with a sound wave symbol beside it. For a full spoken conversation, the one to tap is the sound wave. The next steps are picking a voice and beginning to talk. That sound wave symbol is the icon for voice mode, the beta feature in which a user speaks to Claude and hears its replies.